**Q: I found personal API keys in our Console organization that Claude Desktop apparently made. We've since updated everyone, so those are dead now, aren't they?**

Not necessarily. Claude Desktop versions before 3.1623.0 created a personal API key in the Console organization when a user signed in with Claude Console, and the app doesn't delete those keys. A device that signed in that way and then updates to 3.1623.0 or later keeps using its key until one of these happens:

- You revoke the key in Claude Console.
- The user signs out.
- You set `enforceConsoleSignInOrgList` to `true`. Versions before 5.11492.0 ignore this setting, and on Linux they treat it as an error in `managed-settings.json`.

The device's next sign-in creates no key.